**Q: Shortest name wins for a marketplace slash command, right? So `/deploy` beats `/deploy-app`?**

Not according to the marketplace guide in the command-development skill of the plugin-dev plugin for Claude Code. Brevity (easy to type) is one of three qualities a final name balances, alongside discoverability (clear purpose) and uniqueness (unlikely conflicts). In the guide's illustrative example, `/deploy-app` is chosen and `/deploy` loses for being too generic. The guide recommends recording the reasoning in an HTML comment that lists the rejected alternatives and shows how the final name balances those qualities:

```markdown
<!--
NAMING DECISION:

Command name: /deploy-app

Alternatives considered:
- /deploy: Too generic, likely conflicts
- /app-deploy: Less intuitive ordering
- /my-plugin-deploy: Too verbose

Final choice balances:
- Discoverability (clear purpose)
- Brevity (easy to type)
- Uniqueness (unlikely conflicts)
-->
```